# Questions and Answers: Field Shapes in `anthropic_beta_bedrock_agent`

The `anthropic_beta_bedrock_agent` resource of the Anthropic Terraform provider describes a Managed Agents agent on Amazon Bedrock. These questions cover two nested parts of its schema: the defaults of the memory toolset, which you may set, and the person entry of `created_by`, which you can only read.

**What can go inside `tools.memory_toolset_20261030.default_config`?**
Two things can: `permission_policy`, whose type is Attributes (a nested object), and `enabled`, whose type is Boolean. Neither is required.

**Which attribute decides whether a memory tool call needs confirmation?**
That is the job of `permission_policy`. Placed in `default_config`, it serves as the default permission policy for the memory tools, governing whether their calls are auto-approved or require confirmation.

**What are the choices within that policy?**
The schema lists `always_allow`, `always_ask` and `auto`, each an optional nested attribute.

**Do those choices take parameters?**
No. The three have no fields, so they appear as empty objects:

```terraform
tools = [{
  memory_toolset_20261030 = {
    default_config = { permission_policy = { auto = {} } }
  }
}]
```

**How does the resource describe a person in `created_by`?**
It uses `created_by.person_actor`, which holds a pair of strings. The person's identity provider is in `issuer`, and the person's subject at that identity provider is in `subject`.

**Can `issuer` or `subject` be set in configuration?**
They cannot, because both strings are read-only. This separates them from the optional attributes of `default_config`, which a configuration may include or leave out.